Refusal handling tested against just one part of Claude Platform leaves open how a refused request appears elsewhere. A product that later adopts another feature should confirm how a refusal, the response to a refused request, shows there. Anthropic specifies this for four features by name, each with its own description: batches, threads, compaction and Managed Agents.